On the subject of OAuth scopes, the `/setup-zoom-oauth` skill in the partner-built Zoom plugin for Claude names a specific mistake: "Asking for broad scopes before confirming the exact workflow". What the skill directs instead is identifying the minimum scopes for the user flow. That task is the third step of its workflow, coming after the app model is determined and the grant flow is chosen.